The S&P Global tear-sheet skill in Anthropic's anthropics/financial-services repository reserves bordered tables for financial data only. As a result, the key-value block under the company banner never receives borders. Header metrics such as market cap, EV (enterprise value) and stock price are displayed as inline key-value pairs, meaning a label and its value on the same line, instead of in a separate bordered table.